Checking a change to the Code Modernization plugin's live progress pane (early access) involves two commands. Type checking relies on a declaration file that `/plugin-types` writes into `.claude/types/`:

```sh
tsc -p .
```

The suite in `tests/` covers estates in eight stacks, layout, parsers, and the hooks exercised through the engine's own `$`:

```sh
claude plugin test .
```

The pane's code consists of plain functions under `hooks/`, called from the module that wires the hooks and binds the engine at `session.start`, which is `hooks/register.ts`.